Hobbyists design model-railway layouts with an assistant on Claude Opus 5.5, often over several weekends. Live sessions behave, but the developer suspects the "continue my project" button, which reconstructs an old chat from database rows.

The suspicion is reasonable. Claude Opus 5.5 is a model with preserved thinking, so the Claude API runs a prefix check on any request that sends thinking blocks back. Rebuilding a saved conversation is one of the named causes of failing that check, and it has a fix of its own, separate from the fixes for a changing system prompt, changing tools, or trimmed history. The check fails when `system`, `tools`, or an earlier message differs from what Claude saw when it produced a block, or when a thinking block between others is missing or moved. To confirm that the resume path is the cause, the developer can have an agent check the code.